# Briefing for network and observability teams: Claude Desktop v6.28899.2

Four existing managed keys touching proxies, gateways and telemetry behaved differently after the release of 2026-11-19.

| Key | What changed | Limit or warning |
| - | - | - |
| `egressProxyPacUrl` | Tools in local Code sessions could bypass the proxy for GitHub hosts that the script answers `DIRECT` for. | It did not apply on the Claude API or in sessions that a Claude apps gateway manages. |
| `inferenceStreamIdleTimeoutSec` | It also lengthened the wait for a gateway that sends no keep-alive pings. | Values over 900 added nothing on the Code tab. |
| `otlpResourceAttributes` | A `service.name` set here became the name of Code sessions. | Dashboards filtering on `claude-code-desktop` stopped matching. |
| `inferenceGatewayAutoModeServerChecks` | It became on when unset, and `false` kept Auto mode's built-in safety check. | A Claude apps gateway won't start if the key is in `gateway.yaml`. |

Proxy owners should look at how their script answers for GitHub. The relevant hosts are named in the help for `egressProxyPacUrl`, and a script that returned `DIRECT` for the whole set let all `github.com` subdomains skip the proxy as well.

Telemetry owners only needed to revise filters for Code sessions. Cowork and Chat went on reporting as `cowork`.

Gateway owners choosing `false` for `inferenceGatewayAutoModeServerChecks` got a temporary arrangement. The built-in check applied once users relaunched, and it lasts only until Claude Code drops it.